Claude in Chrome is the extension that lets Claude work inside a user's own Chrome browser, and it is one of two ways Claude can use the web in Claude Cowork. Claude acts on the page the user is already on and uses the accounts the user is already signed in to. For a Team or Enterprise organization to use this option, its users' browsers need the extension deployed or installed.